Upgrading the cluster, swapping or reconfiguring its network plugin, moving the Agent Sandbox controller to another version, or editing the `cma-sandboxes` chart's settings each call for a fresh verification of a Claude Managed Agents sandbox install on Kubernetes. The running dispatcher will not redo the install checks on its own, so the verification is manual: rerun `cma-dispatcher preflight` from your machine after each such change.